On Microsoft Foundry (hosted on Anthropic), the availability listing for the Files API has a single entry: the Messages API, marked Available for all models. The Files API lets a developer upload a file, receive a `file_id`, and reuse the file without sending its content again. A Messages request on this platform can therefore point to an upload from a `document`, `image` or `container_upload` block. Managed Agents, the other API that works with stored files on some Claude platforms, is not listed for Microsoft Foundry (hosted on Anthropic).